An endpoint that needs 6 seconds to finish a TLS handshake, or 6 seconds to return its response headers, is too slow to receive OpenTelemetry spans from the Claude API, since each of those steps is allowed 5 seconds per request. A resend, such as the uncompressed one after a rejected gzip request, doesn't get a fresh overall allowance: the whole delivery ends after 10 seconds. These three values are the delivery timeouts.